Five kinds of handler can run as a Claude Code hook, and each declares its kind in a `type` field: `"command"`, `"prompt"`, `"agent"`, `"http"`, or `"mcp_tool"`. A command handler looks like this:

```json
{ "type": "command", "command": "~/.claude/hooks/check-bash.sh" }
```

Handlers sit in a `hooks` array next to a `matcher`, and that pair forms a group. Groups are collected in an array under the name of a hook event, and the event names are the keys of the top-level `hooks` object in a settings file.